Kwame evaluates AI models for a consulting firm, and he is skeptical of large input sizes. Accepting a huge pile of documents is one thing, he tells his manager, but finding the right detail inside it is another. He wants a number.

Anthropic made the same point when it announced general availability of the 1M-token context window: "A million tokens of context only matters if the model can recall the right details and reason across them." As evidence, Anthropic reported that Claude Opus 4.6 scored 78.3% on the MRCR v2 benchmark, which it described as the highest among frontier models at that context length.

In his notes, Kwame should record the score as Anthropic's reported result, specific to Opus 4.6, with the ranking tied to the 1M-token length and the time of the announcement.